Managed Agents with CopilotKit and AG-UI is a project in Claude Quickstarts (GitHub repository anthropics/claude-quickstarts). It is a personal finance assistant chat app built on a Claude Managed Agent and rendered with CopilotKit. The project demonstrates three techniques: bridging a managed-agent session to the AG-UI protocol, streaming replies token by token with event deltas, and rendering agent tool calls as interactive generative UI components in the chat.